**Three tests an event must pass together**

Deciding whether a study event signals new risk takes three questions. Was its nature, severity or frequency left undescribed in the protocol, consent form, investigator brochure or device labeling? Is it related, or possibly related, to taking part in the research? Does it suggest participants or others face more risk of harm than was previously known or recognized? Only an incident, experience or outcome that meets all three counts as an "unanticipated problem involving risks to participants or others," the OHRP/FDA definition that Anthropic's clinical-trial-protocol skill uses for protocol Section 8.4.